When a tester invited through HackerOne to look for biological jailbreaks sets up a Claude Console account, the choice of email address is fixed. The account has to be created with the tester's @wearehackerone.com email alias, not with a different address. Anthropic places this requirement on participants in its Model Safety Bug Bounty Program, which people join by application.